World Monitor, a global intelligence plugin in the Claude marketplace, comes with skills in addition to the data it draws from the World Monitor MCP server. According to its listing, these skills "keep sources, observation times and data gaps in every answer." As the listing presents it, each answer therefore shows where its information came from, when that information was observed, and where data is missing.